To compare results side by side, the developer of a city library's suggestion box plans to run the same patron comments through a Sonnet model and a Haiku model. Each run has to return identical JSON fields, so she needs to know which model IDs can be held to a fixed shape.

Structured outputs on Claude Platform do that by making Claude's response follow a JSON schema included in the request. Four Claude Sonnet models support the feature: `claude-sonnet-5-6`, `claude-sonnet-5-5`, `claude-sonnet-5` and `claude-sonnet-4-6`. Two Claude Haiku models support it: `claude-haiku-5-5` and `claude-haiku-4-5-20251001`.

She might pair `claude-sonnet-5-6` with `claude-haiku-5-5`. In the Python SDK, both runs call `client.messages.parse()` with the same Pydantic model as `output_format`, changing only the `model` value, and each result is read from `response.parsed_output`.